Over two years, a support lead named Amara pasted every product policy into one huge document and bundled it with her team's skill. Now a simple refund question makes the agent read pages about shipping, warranties and returns too. Her document sits in `references/`, the optional directory of an Agent Skill that holds extra documentation, and the Agent Skills format advises keeping each file there focused. The reason is how loading works: agents pull reference files in on demand, so a smaller file uses less context, the text the agent has loaded for the task. Amara's fix is to split the document by subject, with refunds in one file and shipping in another. A refund question then calls only for the short refund file.